When someone at a law school clinic says "new semester", "add a practice area", "update my config", "change my [thing]" or simply "customize", they are making the kind of request that one skill in Anthropic's legal-clinic plugin is written for. That skill is `/legal-clinic:customize`, kept in the anthropics/claude-for-legal GitHub repository, and it edits the clinic's saved profile. The user can pass it a profile section name or describe the desired change; its argument hint reads `[section name, or describe what you want to change]`.